# Code review: graders that miss correct output in `claude plugin eval`

An author submitted an eval suite for a Claude Code plugin (the command needs v2.1.269 or later). A grader is a pass/fail check on what Claude produced, and these three fail on good runs.

**1. A `regex` grader meant to check a generated report**

```yaml
pattern: Summary
target: files
```

`files` is only the list of paths that were created, so the pattern never meets the report's text. This mistake explains suites in which the right files appear and everything still scores zero. Point the grader at the contents:

```yaml
pattern: Summary
target: { source: file, path: report.md }
```

An `llm` grader, in which a judge model votes on a rubric, takes the same value in `focus`.

**2. A `file_exists` grader on a file that Claude edits**

```yaml
path: src/config.js
```

The scaffold creates `src/config.js` and Claude only modifies it. Because `file_exists` counts files created during the run and no others, this file is invisible to it. Grade the file's contents as shown above, or switch to a `tool_used` grader with `tool: Edit`.

**3. A `regex` grader intended for the trace**

```yaml
pattern: (?i)deploy
```

Two changes are needed. With no `target`, the grader reads `last_message`, the default, rather than the trace. Patterns also use JavaScript syntax, which here rules out inline `(?i)`, so case-insensitivity belongs in `flags`:

```yaml
pattern: deploy
flags: i
target: trace
```

If this pattern later has to include quotation marks, remember that the trace is JSON per line and quotes appear in it as `\"`.